# A planning conversation about a silent research agent

Two engineers are discussing an agent on Claude Platform that runs Claude Sonnet 5.6 through the Messages API.

**Ines:** Testers say that the screen freezes. The agent makes a long run of tool calls and nothing moves.

**Tomas:** An interface that goes quiet during long runs of tool calls is the case that progress updates address. They're short notes that Claude writes between calls, covering what it found and what it does next. We show each one as a status line, and the task stops looking stalled.

**Ines:** Does that put the model's reasoning in front of users?

**Tomas:** No. The notes are written for whoever is watching the agent, and they aren't reasoning. They fit when you want one line per step with no reasoning on screen. We set `thinking.display` to `"updates"` and send the `thinking-display-updates-2026-08-18` beta with each request, since the setting is in beta.

**Ines:** Suppose the analysts ask to see the reasoning as well.

**Tomas:** Then we'd show a summary of the thinking instead. And if the complaint were about silence while Claude thinks, the fitting feature would be thinking titles, which give a status line during thinking.

**Ines:** The other team runs on Managed Agents. Can they copy our setting?

**Tomas:** They can't. An agent in Managed Agents has no `thinking` field, so there's no display setting to change. That setting exists only on the Messages API. They follow their agent's progress with session events.